`instanceof` is the check to run on the result of `$message->parsedOutput()` in the Claude PHP SDK. After a structured outputs request, where Claude's JSON follows the schema derived from your class, that method returns an instance of the class when parsing succeeds. When parsing fails it returns `null` or an error array instead, so narrow the type first and only then touch the fields.

```php
$contact = $message->parsedOutput();
if ($contact instanceof ContactInfo) {
    var_dump($contact);
}
```